**Can I convert Bedrock's stream to SSE before it reaches Claude Code?**

Our gateway normalizes every stream to server-sent events. Clients use the Bedrock format (`CLAUDE_CODE_USE_BEDROCK=1`). Surely Claude Code reads SSE?

Not on that format. With Amazon Bedrock InvokeModel, Claude Code reads the response from `/model/{model}/invoke-with-response-stream` as the binary body Bedrock returns, with this content type:

```
Content-Type: application/vnd.amazon.eventstream
```

Two gateway changes leave Claude Code unable to parse the response. One is converting the body to server-sent events. The other is rewriting the `Content-Type` header. Exempt this route from your normalization, and have the LLM gateway pass both the binary body and the header through as Bedrock sent them.